Anthropic's guide "Zero Trust for AI agents" defines Foundation, its minimum viable security tier, for service authentication as short-lived tokens issued by an identity provider, with automatic refresh. Service authentication is how an agent proves its identity to databases, APIs and other services. To meet this tier, an organization implements OAuth 2.0 or similar token-based authentication, issues tokens whose expiration is measured in minutes, and automates refresh so that no human has to intervene. Credentials are never embedded in code or configuration files.